A software company's support bot retrieves the five best-matching pieces of its knowledge base and hands them to Claude with the customer's question. Each piece runs several paragraphs, and the team is deciding whether references should mark individual sentences or whole pieces.

This pattern is retrieval-augmented generation (RAG), and the pieces are RAG chunks. With citations on the Claude API, the document type settles the question. To let Claude cite specific sentences, put each RAG chunk into a plain text document, which the API splits into sentences automatically. To prevent any further chunking, or to customize additional chunking, put the RAG chunks into custom content documents, whose content blocks are used unchanged. Sentence highlighting calls for plain text, while references to whole pieces call for custom content. Either way, every document needs `citations.enabled=true`.